A browser-based coding assistant shows Claude's answer word by word as it's generated. A tester watches half an explanation appear and then stop, and the fragment stays on the page looking like a finished reply.

This can be a streaming refusal. On the Claude API, a refusal is the response given when a safety classifier, a check on requests and responses, declines a request, and it can end the response partway through. When an app streams, the refusal can therefore arrive after text is already on screen.

Handling only the case where nothing has been shown leaves this gap open. The assistant needs to handle a `stop_reason` of `refusal` in streamed responses too. On a refusal, it discards the partial output, which here means clearing the displayed fragment, and shows the `explanation` from `stop_details` or its own message. It can then retry on another model.